Legal teams act differently depending on whether they are on solid ground or making a judgment call, so they need to be told which one it is. Anthropic's ai-governance-legal plugin builds that need into its instructions for Claude: real ambiguity in an AI regulation must be stated openly, with the directive "Don't paper over uncertainty". The instruction is found in reg-gap-analysis, the skill in the anthropics/claude-for-legal repository that compares new AI rules with a company's governance posture.